**Going back after a runtime upgrade**

Lucía, a front-end engineer, moved a hosted pricing calculator to a newer runtime, didn't like how it behaved, and wants the earlier runtime back. Her agent uses the TypeScript Agent SDK.

The `contract` field of the `Artifact` tool, which publishes local `.html` or `.md` files as hosted pages, sets the runtime version that a published page runs against. It requires Agent SDK v0.3.235 or later. A specific version pins the page or rolls it back, which is what Lucía needs. `"latest"` upgrades, and omitting the field keeps the artifact's current version.

```json
{
  "file_path": "calculator.html",
  "url": "<URL of the existing artifact>",
  "contract": "<earlier runtime version>"
}
```

Agent SDK sessions have the tool off by default. Publishing requires every condition in the artifacts availability table, which sessions authenticated with an API key don't meet.